A schema in `output_config.format` doesn't promise that a Claude API response runs to completion. A model such as Claude Opus 5.6 (`claude-opus-5-6`) can refuse, and a long answer can hit the token limit, so output may halt early in both situations. An invoice pipeline that hands such a result straight to a JSON parser may fail at that step. The safeguard for structured outputs is to look at the response's stop reason first and parse only afterward.